A build engineer runs Claude Code from automation with nobody at the keyboard. Some runs pose a side question, and he needs to know how long an unanswered one can last. He also remembers an upload error that once advised him to stage everything in his repository.

Version 2.1.299 addressed both. In non-interactive sessions, `/btw` side questions now return a timeout error when they are still unanswered after 11 minutes. His automation should expect that error as a possible result and handle it.

The second change concerns `/ultrareview`. The errors shown when it can't upload a repository no longer suggest `git add .`. The suggestion was dropped because that command could stage or commit untracked files such as `.env`. If the engineer saved the old advice in a runbook, he has reason to remove it.